A developer of scheduling software for veterinary clinics starts a long agent job that rewrites appointment reminders. Twenty minutes in, she tightens the wording rules kept in the project's GitHub repository and pushes the commit, yet the agent keeps following the old rules.

Claude Managed Agents behaves this way by design. Skills are folders of instructions built around a `SKILL.md` file. When a session mounts a repository through a `github_repository` resource, the platform scans the root `.claude/skills` directory for them a single time, at session start. That scan uses the repository state checked out at that moment, and later pushes are not picked up.

Her fix is to start a new session with the repository mounted, so that a fresh scan reads the updated skill. Repository skills load only on cloud sandboxes, because self-hosted sandboxes don't support `github_repository` resources.